Leila manages support operations at an online furniture retailer and wants a wallboard fed by data from the Zoom product that her support team uses. Before asking for a plan upgrade, she needs to know what the upgrade would change for API traffic.

According to the rate limiting guide in the Zoom plugin from Anthropic's knowledge-work-plugins repository, the Zoom Contact Center API allows these rates on Pro: Light requests at 20/sec, Medium at 10/sec, and Heavy at 5/sec with 15,000/day. On Business+ (Business, Education, Enterprise and Partners accounts), the figures are Light 40/sec, Medium 20/sec, and Heavy 10/sec with 30,000/day.

Each number doubles between the two tiers. One condition matters for her estimate: the Heavy daily limit is shared with Resource-Intensive APIs, so Leila must count calls in both categories against the 15,000 or 30,000 daily figure.